**Getting Option shortcuts to reach Claude Code in VS Code and iTerm2**

When Option+P won't switch models in Claude Code on a Mac, the terminal has to be told to send Option as a modifier, and the fix depends on the terminal. VS Code users put one entry in their settings:

```json
"terminal.integrated.macOptionIsMeta": true
```

iTerm2 users go to Settings → Profiles → Keys → General, where there are separate controls for Left Option key and Right Option key. Set each of them to "Esc+".